Claude Cowork, the mode in which a user delegates a job to Claude, is the better choice over Claude Chat when two things are true: there is a clear deliverable, and the work touches the user's files or tools. Typical cases are producing a document, building a spreadsheet from a folder of inputs, pulling together research from several places, and taking an action in the browser. It suits a user who would rather hand off the whole job and review what comes back.